For up to 30 days, a Claude Enterprise organization that has applied the HIPAA configuration can read its members' Claude Code (local mode) and Claude Cowork (local mode) sessions in a way that Anthropic's Business Associate Agreement (BAA) covers. Claude Code sessions are missing from this record whenever zero data retention (ZDR) for Claude Code is in effect for the organization. The route to these sessions, which must be turned on for the organization first, is the Compliance API.